A company that serves Claude to its own customers from a Google Cloud project may want retained prompts and responses to sit in a Cloud Storage bucket in that company's project. The feature that stores them there is Enterprise Frontier Safeguards (EFS), offered to such companies, known as platforms, on Claude models on Google Cloud (Google managed). Anyone who sees the label Preview on the Google Cloud side is looking at Google's term for beta, which is the current status of EFS.